**How Anthropic's sales reps run skills automatically**

Sales reps at Anthropic who want a skill to run automatically can queue it through the scheduling feature in Claude Cowork. This is possible because the team's plugin integrates with that feature, according to an Anthropic article dated June 5, 2026. The package in question is the Sales plugin, which bundles skills and MCP connectors for installation in Cowork. Its builder is Jared Sires, a former account executive who became product manager of Anthropic's go-to-market team.